How a repeated workflow gets saved depends on which side panel the user has. The usual route is asking Claude to keep it as a skill, but anyone still on the classic side panel looks below an earlier prompt and clicks the icon there. What that click creates is called a shortcut, the classic side panel's alternative to a skill in Claude in Chrome, the browser extension available on paid plans.